Setup instructions change with the platform that carries your customers' Claude traffic. On Amazon Bedrock (bedrock-runtime), both the application and the setup follow a Bedrock-specific guide. On Claude Models on Google Cloud (Google managed), Google Cloud setup steps for platforms are followed in place of the usual setup. These two, along with the Claude API, Claude Platform on AWS and Claude Models on Google Cloud (Anthropic managed), are where a company can offer Enterprise Frontier Safeguards (EFS) to its customers, and availability is beta on all five.